Testing a new Google Cloud federation rule for the Claude API goes in two stages: compare claims, then attempt the token exchange. The expected claims under Workload Identity Federation are an `email` matching the rule, `aud` set to `https://api.anthropic.com`, and `iss` set to `https://accounts.google.com`. To see what the workload's token really holds, fetch it from the metadata server inside that workload and decode it with `jq`:

```bash
curl -sS -H "Metadata-Flavor: Google" \
  "http://metadata.google.internal/computeMetadata/v1/instance/service-accounts/default/identity?audience=https://api.anthropic.com&format=full" \
 | jq -rR 'split(".")[1] | gsub("-";"+") | gsub("_";"/") | @base64d | fromjson'
```